The Claude Tag page, at claude.ai's Organization settings › Products › Claude Tag, is where Claude Tag (Claude in Slack, Team and Enterprise plans) is managed after launch. It holds:

- The enable switch for the organization
- The `Who can tag Claude` row, whose `Edit` chooses who may use Claude Tag
- The `Direct messages` row, whose `Edit` opens the `Allow direct messages` toggle
- The included-usage meter, if you started on a promotion
- `Claude’s access`, whose `Channels` tab has a page for Slack and for each workspace and channel